Workflow agents do not come out of the 128 other turns that a self-hosted Claude Managed Agents server can run. Suppose an agent uses dynamic workflows (beta) to review hundreds of documents, writing a script that starts one agent for each document. As many as 128 workflow agents can run concurrently on a server, in addition to 128 turns of other work. Both figures describe a server whose `scheduler.max_concurrent_turns` is still at the default.